**Briefing: matter workspaces and recipient relationships in the cease-desist skill**

*Subject.* The cease-desist skill of the ip-legal plugin, in Anthropic's claude-for-legal repository, drafts and triages cease-and-desist letters. Two inputs can change who approves an outgoing letter and how it reads: the active matter and the relationship with the recipient.

*Are workspaces on?* Matter workspaces keep context and outputs separate for each matter. In-house users have them off by default, shown as `✗` for `Enabled` under `## Matter workspaces` in the practice-level CLAUDE.md, and the skill then works from practice-level context. If they are on and no matter has been selected, Claude asks which matter applies. The user either says `practice-level` or runs:

```
/ip-legal:matter-workspace switch <slug>
```

*What the matter adds.* Once workspaces are enabled and a matter is active, its `matter.md` file is loaded for matter-specific overrides, for example a posture override or an approver override. Outputs are written to `~/.claude/plugins/config/claude-for-legal/ip-legal/matters/<matter-slug>/`. Claude must never read a different matter's files unless the `Cross-matter context` setting is `on`.

*What the relationship adds.* Step 3 of send mode asks how the client and the recipient are related, since that affects tone, approver, and whether a draft should be written at all without escalation. A current customer or partner sets off automatic escalation under the practice profile and is flagged before drafting. A former licensee, ex-employee or former partner is likely covered by contract provisions, which are to be cited. With a reseller or channel partner the tone adjusts and the soft-letter path is considered. Direct or adjacent competitors, as well as strangers, get the standard posture.